A customer-facing SQL helper needs one function that tries quick output, drops to normal speed when throttled, and survives brief outages. This Python SDK pattern for Claude fast mode does that. It disables SDK retries, removes `speed` after a rate limit error, re-raises status errors below 500, and bounds the resends for other status and connection errors:

```python
client = anthropic.Anthropic()

def create_message_with_fast_fallback(max_retries=0, max_attempts=3, **params):
    try:
        return client.with_options(max_retries=max_retries).messages.create(**params)
    except anthropic.RateLimitError:
        if params.get("speed") == "fast":
            del params["speed"]
            return create_message_with_fast_fallback(max_retries=max_retries, **params)
        raise
    except (
        anthropic.APIStatusError,
        anthropic.APIConnectionError,
    ) as error:
        if isinstance(error, anthropic.APIStatusError) and error.status_code < 500:
            raise
        if max_attempts > 1:
            return create_message_with_fast_fallback(
                max_retries=max_retries, max_attempts=max_attempts - 1, **params
            )
        raise
```

Call it with `model="claude-opus-5-5"`, `max_tokens=1024`, `speed="fast"` and `messages`. A rate limit error at standard speed is re-raised.